# Reference table: history changes and their preserved-thinking remedies

On the Claude API, a replayed `thinking` block must pass the prefix check, which confirms that the conversation before it is unchanged. `"drop_block"` below means `prefix_mismatch_behavior: "drop_block"` under `thinking.block_binding`, sent with the beta `thinking-binding-controls-2026-08-01`.

| Change | What to do |
|---|---|
| Your code summarizes or cuts older turns | Take the thinking out of the turns that remain, or send `"drop_block"`. A planned drop of this kind is a documented use, whereas masking a recurring edit is not. |
| Keep-tail or background compaction | No append-only client-side form exists without on-demand compaction (beta `compact-2026-09-04`). A rewrite is not required: measure the current scheme, choose `"error"` or `"drop_block"`, and record the choice. |
| A secret, personal data or injected text was removed | Strip by hand, because `"drop_block"` would leave that thinking in the stored history. |
| A gateway moves a `role: "system"` message into the top-level `system` field | Stop moving it, since this invalidates every thinking block in the conversation. |
| Middleware deletes `tools` to disable tool use | Keep `tools` and send `tool_choice: {"type": "none"}`. |
| A saved session fails on each request | Its history holds the edit. Apply `"drop_block"` session-wide or strip by hand, then locate the edit to protect new sessions. Fresh thinking stays valid unless something before it changes again. |

**Stripping by hand.** Delete the block that the 400 names and all `thinking` and `redacted_thinking` blocks after it, and never put them back. Delete every such block when the history has `role: "system"` messages or two adjacent messages of one role. This method also applies where the setting cannot be sent or thinking is off.